**Fastest way to turn off Claude Code dynamic workflows for the entire company?**

An Enterprise organization has two ways to do it. Dynamic workflows, which let Claude run large engineering tasks from start to finish in a single Claude Code session, are on organization-wide by default.

The first way is to add this setting to your managed settings in `managed-settings.json`:

```json
"disableWorkflows": true
```

The second is in the admin interface. An owner goes to Organization settings > Claude Code and toggles Workflows off.

Either one applies to the entire organization. To restrict only a specific group of members on custom roles, leave the Claude Code dynamic workflows capability off in that group's role instead.